**No Microsoft Office in a Linux container, obviously. So how would a Managed Agents agent deal with the .docx, .xlsx and .pptx files I hand it?**

A `cloud` sandbox in Claude Managed Agents (beta) has two kinds of tools for this. For converting files, there is LibreOffice in headless form for Office document conversion, and `pandoc` for general document conversion. For working with the files from Python code, three document libraries are pre-installed: openpyxl, python-docx and python-pptx.

One condition applies to those libraries. They are installed only for the default `python3` interpreter, which is Python 3.11. A script launched with another version's command, such as `python3.12`, will not find them pre-installed. In a self-hosted sandbox, the available tools depend on what your worker provides.